**Context-switching and visual context in Claude**

Starting a new process map and drawing insights out of a complex board are two tasks that one Claude marketplace listing singles out. For either task, the listing says, the integration removes context-switching as a bottleneck and supplies the AI with the visual context required to speed up the work. These claims belong to the entry for the Lucid connector, which links Claude with Lucid documents.